**I've got a long Claude Code conversation with lots of cached context and want to split off some work. Does a fork start cold the way a subagent does?**

A fork can build on what is already cached. It inherits the parent's system prompt, tools, and conversation history exactly. Since the prompt cache works by exact match on the start of a request, the fork's first request matches the parent's prefix and reads the parent's cache.

A regular subagent behaves differently: it has its own system prompt and tool set, so its first request doesn't read the parent's cache and it has to warm one across its own turns. For cache lifetime, forks and subagents both sit outside the main-conversation bucket, where the default is five minutes.